**How do I see and change the Skills I have in Claude?**

*I made a custom skill a while ago and one step is now out of date. Do I have to recreate it? I can't even remember where it lives.*

You can edit it without starting over. In Claude's left sidebar, open Customize > Skills. That list shows every Skill available to you, with Anthropic's built-in Skills and your custom ones side by side. There are two ways to change a skill you use: edit it manually, or ask Claude in chat to edit it, in which case Claude updates the skill's files for you. Iterating this way is how you improve a skill over time.